**Turning off claude.ai-synced plugins in the terminal**

Plugins turned on for a claude.ai account reach Claude Code as synced plugins. A single one is switched off through `enabledPlugins`:

```json
{ "enabledPlugins": { "<name>@synced": false } }
```

Keeping terminal sessions from downloading and loading the synced plugins altogether takes a different key, which may be placed in managed settings or in a user's own user or local settings. On v2.1.273 or later, that key is `syncClaudeAiPlugins` with the value `false`.